**The December 15, 2026 (UTC) boundary for usage with no project**

December 15, 2026 (UTC) is the date from which unassigned usage has a fixed place in Claude Platform's Usage and Cost Analytics API reports by project, a beta feature with the header `analytics-usage-cost-2026-08-24`. Unassigned usage is usage with no project at the time it occurred, and from that date onward it stays in the rows with no project. Usage from before a session was added to a project falls under this rule, so the project's rows don't gain it afterward. Unassigned usage from before the date follows different rules and can move.